Code that drops effort from `high` to `low` with an effort-only `system` message works in the Claude Messages API, in beta and on supported models. A developer moving that workload into an agent session needs a different approach: override the agent's model settings, which sets effort for the session. The change is needed because per-message effort is unavailable in Managed Agents.